`CLAUDE_CODE_NO_FLICKER=1` is the environment variable setting needed to get Claude Code's fullscreen renderer (the flicker-free alt-screen one with virtualized scrollback) in two particular environments: under tmux `-CC`, and over SSH to Windows. In both of them, Claude Code keeps the classic main-screen renderer unless the variable is set to `1`.